Seven platforms offer fallback credit, the discount for retrying a refused Messages API request on another Claude model, and it's in beta (`fallback-credit-2026-07-01`) on all of them. They are the Claude API, Claude Platform on AWS, Microsoft Foundry, Amazon Bedrock, Amazon Bedrock (bedrock-runtime), Claude Models on Google Cloud (Anthropic managed) and Claude Models on Google Cloud (Google managed). On Amazon Bedrock and the Google managed offering, which lack workspaces, the token is bound to your caller identity.